**Q: What's the compatibility rule for reading a thinking block? Same model only?**

The rule is wider than that, but it is bounded. Under preserved thinking on the Claude API, a replayed `thinking` block can be read by the model that produced it, or by one of a fixed set of other models. The API tests this in the model check, using the producing model recorded in the block's `signature`.

Compatibility isn't necessarily mutual. Claude Fable 5.1 reads blocks produced by Claude Opus 5 and Claude Fable 5, while those two models cannot read Claude Fable 5.1's blocks. Anthropic's Preserved thinking page lists the pairings under "Which model switches keep the reasoning on the Claude API."